**`/output-style` over Remote Control or from a relayed message**

Claude Code's `/output-style` command lists and selects only built-in styles when you run it from the mobile app or web via Remote Control, or when it arrives in a message relayed into the session. The reason is that such a turn may not come from the account owner. A built-in choice such as `/output-style concise` works. A custom style name gets the same reply as a name that doesn't exist. When the command lists styles or doesn't recognize a name, it adds a notice beginning `Custom output styles can't be selected over Remote Control or from a relayed message.`